A serverless backend powers a crossword-generation service, and its functions cannot stay alive long enough to watch an agent finish a puzzle. The current fix is a queue message that re-schedules itself and asks for the session's status again and again.

Webhooks in Claude Managed Agents (beta) remove the loop by notifying your endpoint of session state changes, with no polling. The work has three parts:

1. Register the endpoint in the Console.
2. Verify each delivery with HMAC before acting on it.
3. Fetch the details from the API after the delivery arrives.

The third step is needed because the payload is thin. The handler should treat a delivery as a signal that something changed and then retrieve what it needs. In the SDK, session calls live under `client.beta.sessions`, which sets the `managed-agents-2026-04-01` beta header automatically.